Tunde is a product manager at a company that sells scheduling software and offers a Claude connector. A sales colleague asks him which customers could skip the individual sign-in approvals, and whether the company's directory listing could advertise that.

Both questions concern Enterprise Managed Auth, the feature in which Claude connects an organization's users to an MCP server automatically once an administrator has set it up, with no OAuth consent screen for each user. It is available on Claude Team and Enterprise plans, so those are the customers the sales colleague can discuss it with. For the listing, verification status matters: Anthropic marks only Verified connector directory listings as supporting Enterprise Managed Auth. Tunde therefore checks whether the company's listing is Verified before telling sales that it can carry the **Auto-connect** label.